**Seeing your code, the Claude SDK and the Claude API in a single trace**

One OpenTelemetry trace (a tree of timed steps called spans) can show your handler span, your database spans, the Claude SDK's request span and, beneath it, the spans for the work that the Claude API did on Anthropic's side. The nesting happens because the API makes its span a child of the SDK's span. It learns which span is the parent from the `traceparent` header that the SDK adds to each request. This tracing was in beta as of October 13, 2026, and the server-side half is limited to the Claude API.